With the Files API on Claude Platform, ending the retention of a file is done in one of two ways. The developer can delete the file explicitly, using the delete operation that the API offers alongside list and retrieve, or can let the file reach its configured expiration. Deleting files is a free operation. Zero data retention is not a third route, because the Files API (`/v1/files`) is not eligible for it.